Repeated regeneration of `build.ninja` and trouble in reanimated build trees are examples of the native CMake/Gradle instability that a deeply nested project folder can trigger on Windows. For a React Native app built on the Zoom Video SDK, the partner-built Zoom plugin (in Anthropic's knowledge-work-plugins repository) addresses this in its setup guide by recommending that Android builds use a short workspace path, such as `C:\temp\rn-video-sdk-example`.